Noor cloned a colleague's shared library next to her project and wanted Claude Code to work in both folders. When she brought in the new folder from her terminal, a question appeared asking whether she trusted it. Her attempt to do the same in a background run was turned away.

An extra folder is added with the `--add-dir` flag at launch or the `/add-dir` command during a session. Claude Code 2.1.326 (November 16, 2026) changed both, in local terminal sessions, to show the trust prompt for a folder that has not been trusted yet. A background session started with `claude --bg` refuses such a folder.

The order matters for Noor. She should first add the library in an ordinary local terminal session and accept the trust prompt, and only then use the folder with `claude --bg`.